**Why does the Voyage AI Python code for a search query have brackets around the query and a `[0]` at the end, when the document code has neither?**

The two calls differ in role and in count. Using the `voyageai` Python package with `voyage-4`:

```python
import voyageai

vo = voyageai.Client()

documents = ["Rivers provide water and habitat.", "Plants convert light into glucose."]
query = "How do plants make energy?"

doc_embds = vo.embed(documents, model="voyage-4", input_type="document").embeddings
query_embd = vo.embed([query], model="voyage-4", input_type="query").embeddings[0]
```

Your corpus is already a list, and you keep every vector that comes back. A query is one string, so it gets wrapped as `[query]`, and `[0]` pulls out the first vector, which is the one you asked for. Notice the other difference too: corpus text is embedded with `input_type="document"`, while the search text is embedded with `input_type="query"`.